A law firm's IT developer maintains a cleanup tool for the firm's Claude Enterprise organization. After removing a batch of chats, she assumes that every report and spreadsheet Claude handed to users went with them, until a colleague asks whether that is certain.

It is mostly true, with two exceptions. In the unified Claude experience, deleting a chat takes almost all the files that Claude gave the user along with it. A file survives if another chat or project in the organization uses it. Age matters as well: files that Claude gave before October 8, 2026, can remain whichever way the chat is deleted.

Her tool should therefore treat older files and shared files as possible leftovers. The Compliance API lets her remove them explicitly: collect their `claude_file_` IDs with Get chat messages while the chat still exists, then pass each one to Delete file.